**Code review: "Add three cost levers to the claims agent" (Claude API, Python SDK)**

The change adds tool search, code execution and compaction to a six-turn agent on Sonnet at medium effort. `TOOLS` is the agent's tool list, `tool_search` is the tool search tool definition, and `always_on` names the tools that stay loaded.

```python
code_exec = {"type": "code_execution_20260120", "name": "code_execution"}
deferred = [tool_search] + [
    ({**t, "defer_loading": True} if t["name"] not in always_on else t) for t in TOOLS
]
betas = ["context-management-2025-06-27", "compact-2026-01-12"]
edits = [{"type": "compact_20260112"}]
```

**On `deferred`.** Our schemas add up to a few hundred tokens. Deferral earns its keep when schemas reach tens of thousands of tokens; below that, the search step is extra input. The Claude Cookbook's cost-optimization guide (August 9, 2026) tested an agent of this shape and saw cost rise from about $0.050 to about $0.054 per task, with scores of 8/10 and 9/10 instead of 10/10. Please remove it.

**On `code_exec`.** This loop has no numeric work to hand over, so the tool would add tokens to each request and nothing else. In the guide's eval the pass rate held while cost climbed to about $0.058–$0.059 per task. Please remove it.

**On `betas` and `edits`.** The values match the guide's setup for the compaction beta: they go to `client.beta.messages.create` as `betas=betas` and `context_management={"edits": edits}`. The problem is size. Compaction's trigger floor is 50K and our context peaks near 15K, so the edit would be armed on every request without ever firing.

**Verdict:** changes requested, since none of the three lowers cost for this loop.